A coworking-space app caches Claude cost figures, and the cached number for the latest period keeps differing from a fresh query. The developer always sets the end of the range to the current time.

Recent data in Claude Platform's beta Usage and Cost Analytics API is still arriving; it can take up to 24 hours. Each response carries `data_refreshed_at`, the point where complete data ends. For stable results, the developer stores that value and sets `ending_at` at or before a `data_refreshed_at` already seen, so the query covers only a complete period.

This gives repeatable dashboards, but it doesn't make `/v1/organizations/analytics/cost` a billing record. Months that have closed can still be revised. When the company's finance team needs the amount it was actually billed, the invoice is the place to get it.